**Nobody has seen an error in Claude Desktop since we preinstalled the SSH programs, so the installation must be fine. The app validates it, doesn't it?**

Not completely. Claude Desktop doesn't find every fault in `/usr/libexec/claude-desktop-ssh`, the folder on Linux SSH hosts from which it runs the remote server and Claude Code when `sshHostProgramsPreinstalled` is `true`. As the administrator, you have to check the conditions yourself.

They cover the owner and mode (root owns everything, and no one else can write), the kind of file (regular files, no symbolic links), the names (based on the versions) and the file system (not a network share). When one isn't met, users can get the card "Ask your admin to check Claude's installation", but the absence of that card doesn't confirm that every condition holds.